**Q: I'm new to the Claude API and trying to set up webhooks for my organization. It looks like adding a webhook and seeing all the existing ones use the same URL. Is that right, or am I misreading it?**

You're reading it correctly. In the Claude API's beta organization Webhooks API, both operations share the path `/v1/organizations/webhooks`, and the HTTP method decides what happens. A POST creates an organization webhook endpoint, and a GET lists the organization's webhook endpoints.

```
POST /v1/organizations/webhooks
GET  /v1/organizations/webhooks
```

Neither path contains an endpoint ID. The ID appears in the path only for operations on one existing endpoint, such as retrieving, updating or deleting it.